Sofia is adding a vulnerability scanner to her startup's workflows. Out of habit she is about to reference its main branch so that updates arrive by themselves.

The Claude Security GitHub Action should not be referenced that way. Its rule is to pin a release's full commit, never a branch, because the action runs with `sudo`. The plugin's page gives the latest commit, and that commit goes after the `@` in each workflow that uses the action:

```yaml
      - id: claude-security
        uses: anthropics/claude-plugins-official/plugins/claude-security@{full-commit}
```

Here `{full-commit}` stands for the value copied from the plugin's page. Nothing warns of a newer release, so Sofia has to check that page herself. If she has both a pull request workflow and a scheduled one, she updates the commit in each.